A simple evaluation (an eval) for an app built on Claude is a set of example inputs that a developer runs through each Claude model and scores against what good output means for the use case. It belongs at the start of a project, before any production code is written. Nothing elaborate is required: 20 or 30 representative examples, taken from the app's actual workload, are enough to start.